Frequency separates a harmless TLS message from a certificate failure on a Claude Enterprise MCP tunnel. Line up the proxy's log with the requests you sent. If the handshake message shows up once, at the time of a reconnect, it is normal. If a new copy appears every time a request arrives, the certificate that the proxy presents is being rejected by Anthropic and needs investigation. The log message to count is `tls handshake failed`.